**Cutting token usage in a Skill that spans several business areas**

Tokens spent on finance or marketing schemas are wasted when the user's question concerns sales metrics. An Agent Skill, a set of instruction files that Claude reads as needed, can avoid that waste by dividing its material according to domain. Claude then needs to read just the part that matches the question, which in this case means the sales schemas, and irrelevant context stays out. Among the progressive disclosure patterns for Skills with multiple domains, this one is called domain-specific organization.